Eight tools come with one market intelligence plugin in the Claude Marketplace. Three have "tenant" in their names: `morningconsult_active_tenant`, `morningconsult_list_tenants` and `morningconsult_set_active_tenant`. Two have "search" in their names: `morningconsult_search_metrics` and `morningconsult_search_questions`. The remaining three are `morningconsult_data`, `morningconsult_datasources` and `morningconsult_query`. As the shared prefix indicates, the whole set belongs to the Morning Consult plugin for Claude.